**`scopes` in `inferenceGatewayOidc` (Claude Desktop on 3P)**

`scopes` is a space-separated string in `inferenceGatewayOidc`, the deprecated but working identity provider object for gateway sign-in in Claude Desktop on third-party (3P). When it is unset, the browser sign-in requests `openid profile email offline_access`. In ID-token mode (`bearerTokenType` set to `id_token`, the default), the app does not add `offline_access` to scopes that you set. Include it yourself, or users sign in again each time the token expires.

```
scopes: "openid profile email offline_access"
```